**Formatting aside, what does Anthropic expect from the actual instructions inside a skill?**

Four content items appear in the "During development" checklist of Anthropic's Complete Guide to Building Skills for Claude, next to the formatting rules for the folder, the SKILL.md file and its frontmatter. First, the skill's instructions should be clear and actionable. Second, error handling should be included. Third, the skill should provide examples. Fourth, its references should be clearly linked. These items are part of a quick checklist that the guide offers for validating a skill before and after upload, so a skill with correct naming but no error handling or examples still leaves boxes unticked.